**Q: So I'm using the Zoom Video SDK C++/CLI wrapper sample, subscribing to remote users' video and unsubscribing when I'm done. Anything dodgy in how it handles that?**

Two things, both rated medium severity by the production quality review in the Zoom plugin's "UI Integration Guide for Zoom Video SDK Windows" (Anthropic's knowledge-work-plugins repository). First, the wrapper, ZoomVideoSDK.Wrapper, calls `unSubscribe(nullptr)`, and the review says it should pass the actual delegate that was used for the subscription. Second, it leaks memory through `RemoteVideoHandler`, the handler object created when subscribing to a user's video. The recommended fix for the leak is to store the handler and delete it in `UnsubscribeFromUserVideo`.